The IT group of a city library is comparing two ways to run a reading-recommendation chat on Google Cloud. Their comparison sheet has an empty row asking which models can condense a patron's long chat on request.

Both columns get the same answer. The capability is on-demand compaction: the application sends a request with `"compaction": {"type": "summarize"}`, and Claude returns a signed `compaction` block that replaces the older messages. Claude Models on Google Cloud (Anthropic managed) and Claude Models on Google Cloud (Google managed) both offer it in beta through the Messages API, on an identical set of 17 models. Microsoft Foundry (hosted on Anthropic) has that same set.

A model such as Claude Sonnet 5.5 or Claude Fable 5.2 therefore supports the feature under either Google Cloud option, with the `compact-2026-09-04` beta header. Model support for compaction does not separate the two choices.